While testing on her laptop, a developer of a board-game rules helper started `ant apply` in two windows and saw the second one stopped. She concluded that overlapping pipeline runs were safe as well.

The guard is narrower than that. `ant apply`, the command in `ant` CLI 1.30.0 or later that updates Claude API resources from files, halts a second run only when three things match: the user, the machine, and the lockfile (`claude-lock.json`, its record of resource IDs). Runs on two different machines fall outside that protection.

CI has to serialize applies on its own. In GitHub Actions, give the job a concurrency group:

```yaml
jobs:
  apply:
    runs-on: ubuntu-latest
    concurrency: ant-apply # one apply at a time
```